Which blanks are normal? A developer at a beekeeping-supplies shop exported a year of `anthropic_access` and `cmek_preserve` events into a spreadsheet, and the log-position column is empty on many rows. She wants a rule for sorting explained gaps from unexplained ones.

The column is `transparency_log_leaf_index` from the Compliance API Activity Feed, which points into the organization's transparency log (beta). An event is served without it in two cases only:

1. The organization was not enrolled in Access Transparency at the time, either before enrollment or between an un-enrollment and a re-enrollment.
2. The event was recorded before the organization's log was created.

The second case includes the earlier history of an organization that enrolled before the transparency log was introduced. Her rule therefore needs the enrollment periods and the log's creation date. A blank row dated after creation and inside an enrolled period fits neither case and is not expected.